A team that wants its Claude Platform agents, environments, skills, memory stores, vaults and deployments to live in a repository, with version history like any other file, has a recommended route. The resources are written as version-controlled files and handled through the Anthropic command-line tool, `ant`. The specific command for this file-based workflow is `ant apply`.